Aisha joined a mobile team and cloned its repository. A colleague told her that the project already lists the actions Claude Code is allowed to take, yet none of those pre-approvals seem to count on her laptop. She was about to retype the list by hand when she noticed a warning:

```
Ignoring N permissions.allow entries from ... this workspace has not been trusted
```

The cause is workspace trust in Claude Code. The project's `permissions.allow` entries are its allow rules, and Claude Code disregards them for as long as the workspace has not been trusted. `N` is the number of entries that it skipped. The warning gives the missing trust as the reason, not a mistake in the entries, so retyping is unnecessary. What Aisha needs to do is trust the workspace.